`explore`, one of the output formats of the Anthropic CLI (`ant`), is an interactive TUI (terminal user interface). It is what list and retrieve commands open when two conditions hold: the command runs at a terminal, and no `--format` was given. In `ant` versions before 2.17.0, `stream` commands opened it under those same conditions. The command below, typed at a terminal, brings up `explore` instead of printing the agent:

```sh
ant beta:agents retrieve --agent-id agent_01...
```